The charter of the MCP Financial Services Interest Group (FSIG), a Model Context Protocol community group, records two changelog entries. The initial charter was dated 2026-06-25. On 2026-11-20, a clarification was proposed that covered problem-first scope, existing-solution discovery and escalation led by Working Groups. That proposed clarification was subject to Core Maintainer approval.